**Manage keys**, under **Tunnels API** on the **Tunnels** page in claude.ai, is where an Owner starts after any leak on a research preview MCP tunnel whose banner says "This is a beta tunnel." The Owner's steps run in this order:

1. Revoke each active Tunnels API key with **Manage keys**.
2. In **Organization settings > Connectors**, remove each custom connector that points at the tunnel domain.
3. Archive the tunnel.

Archiving the tunnel is permanent.